The intake interview run by `/commercial-legal:matter-workspace new <slug>`, in Anthropic's commercial-legal plugin (claude-for-legal repository), covers seven items. They are the client (the party represented, or the internal business unit if in-house), the counterparty (which may be multiple parties), the matter type, the confidentiality level, key facts in 2–5 sentences, matter-specific overrides to the practice playbook, and related matters, given as the slugs of any connected matters.